A support engineer testing a fix to Anthropic's computer use demo restarts the test container to get a clean state, and it fails with this message:

```
tint2: could not open display
```

The `verify` skill in the `computer-use-demo` directory of the claude-quickstarts repository warns about this case. `docker restart` fails on a stale X lock, and the `tint2` error is the symptom. The skill says to recreate the container instead, which means removing it and running it again:

```sh
docker rm -f cu-verify 2>/dev/null
docker run -d --name cu-verify \
  -e ANTHROPIC_API_KEY=$ANTHROPIC_API_KEY -e WIDTH=1024 -e HEIGHT=768 \
  -p 18501:8501 -p 18080:8080 -p 16080:6080 computer-use-demo:verify
```

Recreating is also the step to take when new source files must be loaded, since Streamlit's file watcher misses `docker cp` replacements after a session has run.